`seed/` and `bin/` are the two supporting folders of Deal Desk, Anthropic's Claude Managed Agents workshop sample. `seed/` contains the shared assets: agent and sub-agent definitions in `seed/agents/*.yaml`, the sandbox config in `seed/environments/research.yaml`, memory entries, fictional target CSVs and the outcome rubric. `bin/` contains idempotent provisioning scripts, which call the Managed Agents API once and write the resulting IDs into `.env`.